A game studio wants its localization pipeline to sign in to the Claude API using the studio's Okta setup. Before scheduling the work, the lead developer asks what access and settings to line up.

The feature is Workload Identity Federation (WIF), where a workload exchanges an Okta-signed JWT for a short-lived Anthropic access token. Three things must be in place:

- **In Okta:** an organization with API Access Management enabled. Custom authorization servers require it, and WIF requires a custom authorization server.
- **In the Claude Console:** permission to create service accounts, federation issuers and federation rules for the studio's Anthropic organization.
- **In the pipeline:** the ability to request a token from Okta's `/v1/token` endpoint and to reach `api.anthropic.com`.

The person doing the setup should also be familiar with the three WIF concepts of service accounts, federation issuers and federation rules.